Someone in a chat room offers a genealogy-site developer a "handy fork" of a Terraform plugin for managing Claude resources, published under a different address. It would be one line to paste in, and he is tempted.

He should decline. A Terraform provider runs with access to the user's Anthropic credentials, so a provider installed from an unofficial address could read them. The Anthropic Terraform provider, currently in beta, has exactly one official source address, `anthropics/anthropic`. It is declared in the `terraform` block of `main.tf`:

```hcl
terraform {
  required_providers {
    anthropic = {
      source = "anthropics/anthropic"
    }
  }
}
```

With that declaration in place, `terraform init` installs the provider from the Terraform Registry. The address deserves a character-by-character check: the first part is plural, `anthropics`, and the second is singular, `anthropic`. Anything else is not the official provider.